Claude Marketplace accepts product submissions from partners that want to be listed. A partner submits its product, and Anthropic's team then reviews it for eligibility, so a listing depends on the outcome of that review. Anthropic describes what it lists as Claude-powered products built for the needs of enterprise customers.